On a CI runner where `jq` is not installed, a script can still read individual fields from a Claude API response. The Anthropic CLI (`ant`) does field extraction itself: the script describes the wanted field as a GJSON path and hands that path to the command. The flag that receives it is `--transform`.